**Files pane redesign in Claude Desktop v1.44121.1**

The Files pane in Code changed in Claude Desktop v1.44121.1 (2026-09-02) to open files as tabs, placed beside a file tree that could be collapsed. The update brought single-click preview tabs, multi-select, and richer right-click menus. It also added inline previews for four file types: PDF, Word, Excel, and PowerPoint.